**The Skills API: skills and their versions**

The Claude Platform Skills API manages two kinds of resource: skills, and the versions that belong to each skill. Eight endpoints cover them, all under the `/v1/skills` path. Each resource has the same four operations: create, list, get and delete.

The four skill-level endpoints are these:

| Operation | Method and path |
|---|---|
| Create a skill | `POST /v1/skills` |
| List skills | `GET /v1/skills` |
| Get one skill | `GET /v1/skills/{id}` |
| Delete a skill | `DELETE /v1/skills/{id}` |

Two paths carry all four operations, and the HTTP method decides what happens. On the collection path `/v1/skills`, a `POST` creates a skill and a `GET` lists skills. On the item path `/v1/skills/{id}`, where `{id}` is the skill's ID, a `GET` retrieves that single skill and a `DELETE` deletes it.

The other four endpoints repeat the pattern one level down, under `/v1/skills/{id}/versions`. There the collection path creates and lists versions of the skill identified by `{id}`, and the item path `/v1/skills/{id}/versions/{version}` gets or deletes one of them. A developer who knows the skill endpoints can derive the version endpoints by appending `/versions` to a skill's path, and then `/{version}` to address one particular version.